**Q: An admin attested to a security control yesterday, and it never reached our SIEM. Our poller reads the entire Compliance API Activity Feed and bumps `created_at.gte` forward after every run. Where did it go?**

Most likely it became queryable after your poller had already passed its timestamp. Security posture activities can show up later than the feed's usual 1-minute indexing lag, carrying a `created_at` that is already in the past. A poller that only asks for newer activities skips them for good, and reading the whole feed offers no protection.

Add two overlapping reads. On every run, re-read the last 4 hours. Once a day, re-read the last 15 days, which also catches an activity that becomes queryable up to 14 days after its `created_at`. Both overlap earlier runs, so deduplicate on `id`.